Credentials saved in an organization's settings on claude.ai reach Claude Code's self-hosted Agent Proxy as secrets and tokens that Anthropic sends, and the proxy takes them unless told otherwise. To make it refuse them, switch `SELF_HOSTED_AGENT_PROXY_ACCEPT_INLINE_SECRETS` from the default `true` to `false`. Separately, the proxy can read a secrets file. No path is preset for that file, so its location has to be supplied in `SELF_HOSTED_AGENT_PROXY_SECRETS_FILE`.

```bash
# Refuse what Anthropic sends from the organization's saved credentials
export SELF_HOSTED_AGENT_PROXY_ACCEPT_INLINE_SECRETS=false
```